**Q: What do I8 and I9 mean in validate-plugins?**

They are two of the invariants, the numbered security and policy rules that the `validate-plugins` action in anthropics/claude-plugins-community applies to Claude plugin marketplace entries. I8 concerns vendored plugins: the vendored `source` path must exist, and it must contain `.claude-plugin/plugin.json`. A missing path or a path without that manifest file violates it. I9 concerns the values in `source`: all string fields under `source` must contain no shell metacharacters. By default the `warn-invariants` input is `"I1 I3 I5 I8"`, which treats I8 as a warning instead of an error. I9 is not on that list.